A first-time investigator knows the effect she hopes her drug will show but has no view yet on error rates or how many participants will leave early. She wonders whether she can still get an enrollment estimate. With the clinical-trial-protocol skill from Anthropic's anthropics/healthcare repository, she can, because those three parameters are optional. When the user supplies no values, Claude passes these defaults to `scripts/sample_size_calculator.py`:

```bash
--alpha 0.05 --power 0.80 --dropout 0.15
```

Alpha is the Type I error rate, 5%. Power is 80%, and the expected dropout rate is 15%. The same defaults apply to continuous endpoints (such as a mean change) and binary endpoints (such as a success rate). Claude asks whether she wants to customize them, and any value she provides replaces the default.